**Case study: an idea that missed the bottleneck**

A developer maintains a research agent on the Claude API. Each task runs a loop of model calls with tool executions in between, and users complain that tasks take too long. She arrives with a plan and types:

```
/claude-api latency-optimize try caching and a smaller model
```

Text after the subcommand is treated as the request. Because she named two changes, those two set the scope. Had she typed the subcommand alone, or added "make it faster", a question or a target, the work would have taken a different shape.

Profiling comes before any billed run. The code that calls the API and the existing timing logs are read to establish what the user waits for, which for an agent is the entire task: every call in the loop and everything between calls. Her project has no eval, and this step doesn't require one.

Two findings emerge. The agent already has prompt caching code, so the first job is to see whether it functions. The logs show cache reads above zero, which confirms it is working and means "try caching" is mostly done. The second finding is that the largest share of each task passes while a slow search tool executes, outside the model altogether.

That second finding limits her idea. Caching reduces the prompt reading that contributes to time to first token, the delay before a response starts. A model swap also affects only the model's share of the task. Neither change touches tool execution. A change shortens a task only where it reaches the time being spent, so after addressing her two ideas the reply adds one further suggestion, stated once: look for a lever that reduces time outside the model.